An indie game studio's task board has a button that sends a backlog item to Claude Opus 5.6. The developer wants a duration beside each item and has started drafting elaborate system prompt instructions on how to estimate.

None of that is needed. Claude Opus 5.6 can estimate how long its own work will take with no prompt changes. A plain question works for a single task ("How long will refactoring the save system take you?") or for a whole roadmap.

Two cautions apply. The estimates are rough, so the board should present them that way. They also usually assume that the model itself does the work. For items assigned to the studio's artists or programmers, the prompt has to say that people will do the work, for example: "Two human programmers will build this. How long will it take them?"